The same screen-controlling agent that updates timetables in a bus company's scheduling software is deployed in two clouds on Claude Sonnet 5.5. The Amazon Bedrock deployment runs normally. The Google Cloud one stops at the first request with 400 `'claude-sonnet-5-5' does not support tool types: computer_20251124.`

The platforms differ in which computer tool they accept for this model. On the Claude API and Google Cloud, a `computer_20251124` tool sent to Claude Sonnet 5.5 returns that 400. Amazon Bedrock still accepts the earlier tool for Claude Sonnet 5.5, which is why that deployment showed no error.

For the Claude API and Google Cloud, the developer declares the computer toolset in `tools`:

```json
{
  "tools": [{"type": "computer_toolset_20260801"}]
}
```

The Bedrock allowance does not carry over to Claude Sonnet 5.6, which rejects `computer_20251124` on Bedrock too.